Some organizations send their AI traffic through Amazon Bedrock, Google Cloud Vertex AI, Microsoft Foundry, or an LLM gateway, and want staff to use Claude while building slides. Staff in these organizations do not each need a Claude account, because an admin can deploy the PowerPoint add-in through that platform or gateway. The add-in is Claude for PowerPoint, and Anthropic's guide "Use Claude for M365 with third-party platforms" covers this kind of deployment.